**Streaming from Claude, I got a `redacted_thinking` block and waited for deltas to fill it in. Its content never came. Did I miss events?**

Look at the first event. A `redacted_thinking` block, which the Claude API can return when part of the reasoning is redacted for safety, arrives whole in `content_block_start`. A regular `thinking` block behaves differently: it opens with an empty `thinking` string and fills in through deltas.

An estimated token count can still follow a redacted block. That count is in beta, and the `thinking-token-count-2026-05-13` beta header turns it on by adding `estimated_tokens` to `thinking_delta` events. If you assemble blocks from the stream yourself, allow for those events, because a redacted block has no text field.